Reviewing an intern's pull request, Hana spots the Anthropic key pasted at the top of `client.py`. The code also trusts whatever the tool server sends back and lets any tool run.

For a Python client of the Model Context Protocol (MCP), such as the one in the "Build an MCP client" tutorial (Python MCP SDK 2.4.0 or higher), three security practices apply. Store API keys securely in a `.env` file, validate server responses, and be cautious with tool permissions.

The key fix takes two commands, the second of which adds the file to `.gitignore`:

```bash
echo "ANTHROPIC_API_KEY=your-api-key-goes-here" > .env
echo ".env" >> .gitignore
```

Calling `load_dotenv()` from the `python-dotenv` package then loads the variable at startup. Hana requests that change and leaves review comments on the other two points: checking server responses and being careful about what tools may do.